A signature alone does not bring an organization's Claude usage under HIPAA coverage from Anthropic. The products also have to be reached through their HIPAA-ready configurations, and for Claude Code, running with zero data retention (ZDR) counts as meeting that configuration condition. These two conditions, signing and using the right configuration, always apply to coverage under Anthropic's Business Associate Agreement (BAA). Compliance with applicable legal obligations stays the customer organization's responsibility while it uses the services.